Fatima notices her alert channel has been silent for days. Inspecting the organization's event receiver, she sees `"state": "disabled"` and some text in `disabled_reason`. Her server is healthy, and she wants notifications flowing again.

She updates the Claude API organization webhook endpoint with `state` set to `"enabled"`. That resumes deliveries and clears `disabled_reason`, so she should copy that text first if she wants a record of it.

```bash
curl https://api.anthropic.com/v1/organizations/webhooks/$WEBHOOK_ENDPOINT_ID \
    -H 'Content-Type: application/json' \
    -H 'anthropic-version: 2026-10-21' \
    -H 'anthropic-beta: webhooks-2026-10-07' \
    -H "Authorization: Bearer $ANTHROPIC_API_KEY" \
    -d '{"state": "enabled"}'
```

Re-enabling does not replay the gap: events from the disabled period are never delivered. The feature is in beta, hence the `anthropic-beta` header.